**Autocomplete offers me both `Anthropic` and `AsyncAnthropic` from the `anthropic` package. Are these different APIs with different parameters?**

They take the same request. `Anthropic` is the Anthropic Python SDK's synchronous client and `AsyncAnthropic` is its asynchronous one. Each sends a message through `client.messages.create(...)` with `model`, `max_tokens` and `messages`. What differs is how you run the call: the sync client returns the message directly, while the async call is awaited inside an `async def` coroutine that you start with `asyncio.run(main())`.

```python
import asyncio
from anthropic import AsyncAnthropic

client = AsyncAnthropic()


async def main() -> None:
    message = await client.messages.create(
        model="claude-opus-5-6",
        max_tokens=1024,
        messages=[{"role": "user", "content": "Hello, Claude"}],
    )
    print(message.content)


asyncio.run(main())
```

With `Anthropic`, drop `await`, the coroutine and `asyncio.run`.